Server tool usage is tracked by `/v1/organizations/usage_report/messages` in addition to token counts. The term means use of server-side tools, with web search as an example. An organization therefore gets tool activity from the same endpoint that measures uncached input, cached input, cache creation and output tokens. This is the usage endpoint of Claude Platform's legacy Usage and Cost API; it is supported for Claude Console organizations and requires Admin API credentials.